A podcast-transcription service sends every Claude request under its own identity and charges each studio's Claude organization. Since nothing uses the tokens returned when a studio links, a developer proposes discarding them and fetching them later if needed.

There is no later fetch. In Linked billing (Claude Platform OAuth, beta), the code exchange hands over the OAuth tokens a single time. If you asked for a refresh token through `offline_access` and lose it, the only way to get one again is to unlink the customer and have them link once more.

The developer is right that requests sent as the operator service account, your back end's own identity, work without these tokens. They become necessary for using a separate credential for each customer, so save `access_token` and any `refresh_token` as secrets as soon as the exchange returns.